**Showing users which document backed each statement**

To display sources under an answer, an application needs the response's text blocks to carry references to the content they rely on. The Claude Messages API adds those references for search results (your own text, sent with a source and title) only on request, since the default is disabled. The opt-in is `citations.enabled`, set to `true` on every `search_result` block in the request. With the Python SDK it is an argument of `SearchResultBlockParam`, and it works with any Claude model.

```python
from anthropic.types import SearchResultBlockParam, TextBlockParam

result = SearchResultBlockParam(
    type="search_result",
    source="https://docs.company.com/overview",
    title="Product Overview",
    content=[TextBlockParam(type="text", text="Acme Dashboard supports real-time alerting.")],
    citations={"enabled": True},
)
```